An Inference hooks request reaches a Claude Enterprise organization's AI security server as an HTTPS `POST` from Anthropic, addressed to the endpoint that the organization configured. Its body carries the conversation transcript for the server to evaluate. Signing follows the Standard Webhooks specification (https://www.standardwebhooks.com/) and begins once the organization generates its signing secret. From then on each request is signed, which lets the server verify that Anthropic was the sender.